For the current wording of a path in a Claude Tag Bundle, go to the object that holds it: read the domain entry, or read the credential. If the credential is read-only, open claude.ai, the single place where its paths appear. The Activity Feed can't supply the wording, because a comparison of the rule events `ccr_agent_proxy_rule_created` and `ccr_agent_proxy_rule_updated` misses edits to the text of a path pattern or path prefix. Organizations need Claude Enterprise to use the beta Claude Tag API.